Switching models partway through a compaction test on the Claude API can hide a problem, since a model unable to read a thinking block discards it and raises no error. Pick a model that runs the prefix check (validation of sent-back thinking against its conversation), such as Claude Fable 5.1, and use it throughout. Chat briefly with thinking enabled, compact the earlier turns, and retain one or more turns holding thinking. The follow-up request sends the compaction block, then the retained turn, then a new `user` message, and it sets the beta field `thinking.block_binding.prefix_mismatch_behavior` to `"error"`.